Once the code of a Claude support chatbot has been wrapped into an HTTP service, one piece of the integration remains. A policyholder with a question about car insurance still needs an easy way to interact with the Claude-powered agent. Providing that comes after the API wrapper in the two-step approach to bringing Claude into a support workflow, and it consists of building a web interface: a user-friendly web UI for talking with the agent.